**Q: Skill names in WordPress Lead Generation & CRO - Automations.app?**

The WordPress Lead Generation & CRO - Automations.app plugin in the Claude marketplace includes six skills:

1. `wordpress-blog-traffic-lead-capture`, for turning blog traffic into opt-ins.
2. `wordpress-contact-quote-form-optimizer`, for contact, demo and quote forms.
3. `wordpress-lead-follow-up-builder`, for drafting follow-up after an inquiry, demo, quote or download.
4. `wordpress-lead-generation-audit`, for diagnosing why a public URL is not getting quote requests, demo bookings or subscribers.
5. `wordpress-lead-quality-attribution`, for measuring qualified leads.
6. `wordpress-missing-leads-troubleshooter`, for a contact form that says it submitted while leads or notifications are missing.

Every one of the six names begins with `wordpress-`.